**I read that people scrutinize Claude's output less when it makes an app or a document. Does anyone know why?**

No cause has been established, but Anthropic's AI Fluency Index report (February 2026), a study of Claude.ai conversations, offered three possible explanations for lower evaluation of artifacts, meaning outputs such as code, documents and interactive tools. First, polished, functional-looking work may seem finished, so users treat it as finished. Second, artifact tasks may hinge more on aesthetics or functionality than on factual precision; designing a UI differs from writing a legal analysis. Third, the evaluation may happen where the researchers couldn't see it, when people run the code, test the app elsewhere or share a draft with a colleague.